"Limited to billing customers" describes an organization on which Anthropic has placed a restriction under Linked billing, the Claude Platform OAuth beta. An operator without this limit decides on each Claude API request whether the linked customer or the operator pays. An operator with it has no such decision and must bill the customer. If a limited organization tries to pay for a request itself, the Claude API refuses it with `linked_billing_required`.